"It worked that way on the last project," says a contractor who is pricing a language-flashcard app that will call Claude through Microsoft Foundry. Her estimate rests on memory: what the model does with no reasoning settings, which effort values it takes, and which features Foundry offers.

Each of these changes across releases on Claude Platform. Before estimating, she should look up three things for the exact model and platform in the current documentation or the live Models API:

1. What happens when `thinking` or `effort` is omitted from a request.
2. Whether the model accepts `effort`, and at which levels.
3. Whether each feature the app needs is available on Bedrock, Vertex or Foundry.

Her estimate should not record the answers as permanent facts, because a later release or a different model can change them. She repeats the lookup whenever either one changes.